**A short glossary for Agent Skill authors**

An Agent Skill is a directory of instructions and resources for Claude, built around a `SKILL.md` file. These five terms come up often when writing one.

*Fully qualified tool name.* This is a reference to an MCP (Model Context Protocol) tool that includes the server it belongs to, written as `ServerName:tool_name`. In `BigQuery:bigquery_schema`, the part before the colon is the server, `BigQuery`, and the part after it is the tool, `bigquery_schema`. `GitHub:create_issue` reads the same way. A Skill should always name MCP tools in this form.

*"Old patterns" section.* A Skill should generally contain no time-sensitive information. When such material has to stay, this section is the place for it.

*Progressive disclosure.* In this arrangement Claude reads `SKILL.md` when the Skill becomes relevant and opens other files only as a task needs them. It is the remedy for an overgrown Skill: the `SKILL.md` body performs best below 500 lines, and anything beyond that is split into separate files. References to those files should go one level deep.

*Validation steps and feedback loops.* A validation or verification step is a check on an operation, such as a script that inspects a plan file before changes are applied. Critical operations should have one. Tasks where output quality is critical should also include feedback loops.

*Voodoo constant.* The phrase describes a value in a Skill's code or scripts that has no justification. An effective Skill contains none, because a reason stands behind each of its values.